The answer key in the Claude Cookbook's scheduled repository reviewer (Claude Agent SDK, Python) is the set of planted bugs and known changes in its demo repository. A correct first run reports both planted bugs: the environment leak in `app/config.py` and the missing zero guard in `app/math_utils.py`. Between cycles the zero guard is fixed and `app/retry.py` is added with an unbounded retry loop. A correct resumed follow-up then reports a three-part delta, in which the config leak keeps its earlier id, the zero guard's id moves to `resolved`, and the retry bug arrives as a new finding.